**Confirming `allowManagedModsOnly` on a machine**

`allowManagedModsOnly`, the Claude Code managed settings option that refuses user-installed mods, can be verified directly on a user's machine. Start Claude Code there with `--plugin-dir` and the path of a directory holding a mod (a plugin that runs code inside Claude Code):

```
claude --plugin-dir ./first-mod
```

With the option in force, the mod's hooks don't run. The built-in guard's message appears in both the transcript and the debug log, and it names the mod and `allowManagedModsOnly`.